**What happens to an ordinary `Error` thrown inside a tool?**

Quick one. Anthropic TypeScript SDK, beta tool helpers, and my `run` throws `new Error(...)`, not a `ToolError`. Does the message get lost?

**Answer:** It survives. When a tool's `run` function throws a plain `Error`, the SDK turns that error's message into a text content block. For example, in a tool defined with `betaZodTool`:

```typescript
run: async (input) => {
  throw new Error(`Nothing found for ${input.location}`);
}
```

The message string becomes a text block. For failures you intend to report to the model, the SDK has a dedicated class, `ToolError`, imported from `@anthropic-ai/sdk/resources/beta/messages`. That class takes a string or text blocks, since the Claude API refuses error results containing anything else.